A mobile developer, Elif, relied on the status beside each unattended Claude Code job to decide where to look next. Now and then a job flipped back to `Working` for no reason she could see, and she opened it only to find no new text to read.

Her overview was agent view, the research-preview screen opened with `claude agents`, which groups background sessions under states such as Needs input, Working, and Completed. The misleading flip came from turns that contained no readable text. In Claude Code v2.1.205, such a turn began keeping the session's previous state instead of switching it back to `Working`. After Elif moved to that version, a session that produced a turn without readable text stayed in the state it already had, and she could go by the grouping rather than opening each conversation to confirm.